**How should an MCP server ask for a password or API key?**

Passwords, API keys, access tokens, and payment credentials should never travel through a Model Context Protocol (MCP) client or enter the LLM context when a server asks the user for them. A server that needs such a value gives the user a URL to open, and the entry happens out of band. That approach is URL mode elicitation. Putting these fields in a client-rendered form, which is form mode elicitation, is prohibited for servers under MCP protocol version `2026-07-28`.